**Any harm in giving every session read_write on our shared reference memory store? It seems easier than deciding case by case.**

It makes growth harder to trace. In Claude Managed Agents, memory stores (beta) persist information across sessions, and a session that only reads shared reference material has no need for `read_write` access. Attach the store to those sessions with `read_only` instead.

Reserve write access for the sessions that actually add new memories. With fewer writers, it's easier to tell where a store's growth is coming from. That matters because each store is limited to 10,000 memories, and at that limit writes to new memories fail, although existing ones remain readable and editable.